`pause_turn`, the Claude Messages API stop reason for a server-tool loop that reached its iteration limit, splits one turn across several responses. Once the continuations finish, the last response contains only the final part of that turn. An application that wants to display the entire turn, or to carry on with the conversation afterward, has to keep the paused responses along with the last one.